No role in an Enterprise Frontier Safeguards (EFS) storage stack can write, alter or delete what a customer says in reply to a review case. Anthropic's access to those replies is read-only, and it works only if they use the S3 bucket's default encryption, not some other KMS key. Whoever writes a reply needs, beyond read permissions, `kms:GenerateDataKey` and `kms:Decrypt` on the bucket's key and `s3:PutObject` on the destination. That destination is the `review-responses/` folder, written `review-responses/*` in the IAM policy.